An engineer building a homework-feedback tool launches a fresh container for every student's session. To get it working quickly, he copied all of his credentials into each container. A reviewer asks whether one container's credentials reach beyond its own session.

On a self-hosted Claude Managed Agents server, they do if the container holds `ANTHROPIC_ENVIRONMENT_KEY`. That key, which the `cma-server-admin` CLI prints when it creates an environment, is accepted by the server for every session in the environment. A session's container needs access to only one session, so the key must not be passed into it.

The credential to pass in its place is the work item's secret, which the server accepts for that one session only. He writes the secret to a file that only the container's user can read, sets `ANTHROPIC_WORK_SECRET_FILE` to its path, and runs `ant beta:worker run` in the container.